A connection to another website, or an uploaded file that is still under check or failed its check, blocks one way of sharing a Claude artifact. You find out from the "Share" menu, which says so when the artifact falls into either case. The method these artifacts can't use is inviting specific people by email, a feature in beta on Pro, Max, Ultra, Team, and Enterprise plans.